**Our virtual desktops get wiped back to a clean state every time someone signs out. The Cowork readiness check passed on the pool, so are we finished?**

One step remains. When you deploy Claude Desktop for Claude for Government on Windows virtual desktops that reset when users sign out, you should also keep each user's Windows profile. This comes on top of the general rule for virtual desktop infrastructure: the app's virtual machine, used by Cowork (the agentic workspace in Claude Desktop) and by Advanced file analysis in Chat, can start only where the hosting platform exposes nested virtualization. The readiness check on one desktop per pool tells you where to offer those features, and profile retention is the added measure for desktops that reset.